Reusing an existing first-party key is a dead end when an application moves to Claude Platform on AWS. A key issued by the standard Claude Console (platform.claude.com) for the first-party Claude API isn't accepted by the AWS endpoint. Obtain a replacement in the AWS Console: open **Claude Platform on AWS → API keys**, press **Generate a key**, and copy the value. Then either pass that value as a client constructor option or place it in `ANTHROPIC_AWS_API_KEY`.